# Pull request: split the end-of-round system message

**Problem.** Our deployment agent, built on the Claude Messages API with `claude-opus-5-6`, closed each tool round with a single `role: "system"` message. That message held a reminder, sometimes a `tool_removal` block, and sometimes `output_config`. We marked it `clear_at: "next_user_message"` to make it turn-scoped, meaning that it stops rendering once a later user message exists. Three failures followed.

1. `clear_at: Extra inputs are not permitted`. The beta value was missing.
2. A 400 error, `a turn-scoped system message supports text blocks only`. Its `content` may be a string or `text` blocks, so `tool_addition` and `tool_removal` cannot be turn-scoped.
3. A 400 error, `output_config is not permitted on a turn-scoped system message (clear_at: 'next_user_message')`.

**Changes.**

- Requests send `mid-conversation-system-clear-at-2026-08-21` in the `anthropic-beta` header. The Amazon Bedrock (`bedrock-runtime`) path uses InvokeModel, so it places the value in the body's `anthropic_beta` array.
- Tool changes (themselves in beta) and `output_config` move to their own system messages with no `clear_at`.
- The turn-scoped message now holds text alone:

```json
{
  "role": "system",
  "clear_at": "next_user_message",
  "content": "Check the rollout status before starting the next step."
}
```

- The loop used to emit one user message per tool result, with the reminder after the first. That put a `user` message directly behind a system message, which returns a 400 error. All of a round's `tool_result` blocks now share one user message, and the reminder follows it.
- A fresh copy of the reminder is appended after every such message. Our tools run client-side, so each `tool_result` message clears the previous copy.

**Note for reviewers.** Claude Sonnet 5.5 might ignore a reminder that follows every tool result. If we switch to it, we should send reminders less often.